A logistics director approved an AI agent project in the spring and can't understand why it still isn't live, since the developers say the agent logic was finished weeks ago. She wants to know whether this is unusual.

Alexander Bricken addresses this pattern in "Don't let infrastructure slow down your agent build," a Claude Platform article dated December 14, 2026. It belongs to Anthropic's Notes from the Field series, in which Anthropic forward deployed engineers and technical deployment leads share best practices from real customer deployments.

The article's thesis is that enterprise agent projects are rarely delayed because the agent is too hard to build. More often they are blocked on data, access and infrastructure. For the director, the more likely explanation lies in what surrounds the agent, which the article says usually belongs to several different teams.